Which Maven dependency gives a Java build access to the Claude Managed Agents (beta) classes? The bindings ship inside the Anthropic Java SDK, so that SDK is the dependency to add. Three values describe it: the group is `com.anthropic`, the artifact is `anthropic-java`, and the version in Anthropic's Managed Agents setup for Java is `3.24.0`.

```xml
<dependency>
    <groupId>com.anthropic</groupId>
    <artifactId>anthropic-java</artifactId>
    <version>3.24.0</version>
</dependency>
```

Imports beginning with `com.anthropic.models.beta` come from this artifact.